**Who does what: the division of labor in Claude's async tools**

On the Messages API, an async tool call is one that your application answers twice. The first answer is a `tool_result` block with `status: "running"`, sent right away. The second is a `tool_result` block for the same call, sent later with the outcome. Three parties are involved, and most of the duties fall on the application.

| Party | What it does | What it doesn't do |
| --- | --- | --- |
| Messages API | Reads each call's state from the conversation | Hold a connection during a wait, measure a timeout, or report running calls |
| Claude | Keeps working, and calls the wait tool (`wait`) when nothing is left to do or say until a result arrives | Perform the waiting |
| Your application | Runs the work, records which calls are open, waits, and sends each result when it's ready | Answer `wait` before the slow tool has finished |

The `wait` call can look like a pause inside the API, but the pause happens in your process. While your application leaves that call unanswered, no request is in flight.

Bookkeeping matters most when Claude doesn't call `wait`. Suppose that a build is running and Claude tells the user so, then ends its turn with no tool call. This is normal behavior, and the job is still unfinished. Nothing from the API will remind you that the build's call is open. Your own record of running calls is what tells you to deliver the build's result in a new `user` message when it completes.